Mei, a cloud engineer at a game studio, is listing the infrastructure to prepare before her team's agent on Amazon Bedrock starts keeping memories. She has penciled in a new S3 bucket and a mount in the sandbox, and she wants to know if either belongs on the list.

With the managed backend, neither does. In the beta Memory Stores API of Claude Managed Agents for Amazon Bedrock, a memory store's backend is where its memories are kept. The backend type `BetaManagedAgentsMemoryStoreBackend` is defined as `BetaManagedAgentsManagedMemoryStoreBackend`, an object with this field:

```
type: "managed"
```

Under this backend, the service manages the memories. The user supplies no S3 bucket, and nothing is mounted in the sandbox. Mei crosses both items off: she has no bucket to provision for the store and no mount to look for in the sandbox.